**Q: I'm tidying up a Slack channel's page in the Claude Tag settings. I originally attached this bundle from the bundle's page, so do I have to go back there to detach it?**

No. A Claude Tag bundle that was added directly to a workspace or channel can be removed on that place's own page, and it doesn't matter which of the two pages you used to add it. Under **Claude's access**, open the bundle's row menu and select **Remove from** followed by the place's name. The bundle comes off at once.

The condition is that the bundle was added to that place directly. Removing it from a channel takes away only that channel's addition, and bundles on the workspace or on **Slack** (every connected workspace and channel) still apply there.